Continued responses under the Claude API's fallback credit beta, available for models such as `claude-opus-5-6` and `claude-fable-5-2`, keep thinking on in one case only. That case is a refused partial output whose end was a server tool result or an MCP tool result. For any other ending, the fallback model that receives the retry resumes the text directly.